# Meetings, Webinars and Users Compared

The file `references/events.md` belongs to the webhooks skill of the Zoom plugin, a partner-built Claude plugin in the GitHub repository anthropics/knowledge-work-plugins. It lists Zoom webhook events, the notifications that Zoom sends about actions, in four groups: meeting, recording, user and webinar. Three of those groups overlap enough to compare directly.

| Action | Meeting | Webinar | User |
|---|---|---|---|
| Created | `meeting.created` | `webinar.created` | `user.created` |
| Updated | `meeting.updated` | `webinar.updated` | `user.updated` |
| Deleted | `meeting.deleted` | `webinar.deleted` | `user.deleted` |
| Started | `meeting.started` | `webinar.started` | not listed |
| Ended | `meeting.ended` | `webinar.ended` | not listed |
| Activated | not listed | not listed | `user.activated` |
| Deactivated | not listed | not listed | `user.deactivated` |

All three resources share the first three actions: created, updated and deleted. Meetings and webinars then add started and ended, so the five webinar events mirror the five meeting lifecycle events exactly, with only the word before the dot changed. Users also have five events, but their last two are activated and deactivated.

The match between meetings and webinars stops at the lifecycle. The meeting group has nine entries in all, because it adds four events about activity inside a meeting: `meeting.participant_joined`, `meeting.participant_left`, `meeting.sharing_started` and `meeting.sharing_ended`. The webinar group in this reference lists no participant or screen-sharing events.

Recording events, the fourth group, fit the table poorly. That group has no created or updated entry, and it includes actions such as paused, resumed, completed and trashed that appear nowhere else in the reference.